**`GITHUB_TOKEN` for the GitHub MCP server example**

`GITHUB_TOKEN` is the `.env` entry that holds a GitHub Personal Access Token for the Claude Cookbook example connecting a Claude Agent SDK (Python) agent to the official GitHub MCP (Model Context Protocol) server. The line in the `.env` file looks like this:

```
GITHUB_TOKEN="<token>"
```

When creating the token, the easiest way to get the demo working is to select the "Fine-grained" type and keep the default options, meaning public repos and no account permissions.